**New analyst here. Some charts in Claude Data have a certified badge on them. What does it mean?**

The badge tells you the chart was built on a certified query. In Claude Data, formerly Claude Dashboards, a data team can certify the queries that everyone should use, and any chart built on one of those queries carries a certified badge. The certification is applied to the query by the data team, and the chart shows the badge because of the query beneath it. Anthropic released certified queries in beta when Claude Data became generally available.